**Q: My boss keeps asking what we got back for the money we put into each ad platform. Does the Windsor.ai for CRM & Pipeline plugin have a quick way to show that in Claude?**

Run this command from the plugin:

```
/ad-spend-to-revenue
```

It shows ad spend per platform next to the leads, deals and won revenue that the CRM attributes to that platform. The output also includes cost per lead and return on ad spend. The attribution is the CRM's own, and the breakdown is per platform. For costs broken out by individual ad campaign, the Windsor.ai for CRM & Pipeline plugin has a different command, `/cost-per-lead`.